# Review of a rollout plan: Claude for M365 on Bedrock direct

The plan under review for the Claude for M365 add-in:

```
1. Deploy the manifest to the Finance group only, so only Finance can use the Bedrock role.
2. Run /claude-for-msft-365-install:update-user-attrs and /claude-for-msft-365-install:bootstrap.
3. Set "Assignment required?" to Yes on Anthropic's Entra application.
4. Assign the parent group "All-Analysts" afterward.
```

**Line 1 is wrong.** Deployment groups decide who receives the manifest, not who can assume the role. The trust policy accepts any ID token that Microsoft Entra ID issues in the tenant for the add-in's application ID, and applications are open to all tenant users by default. Any tenant user holding the role ARN, which is not a secret, can invoke Claude models at the AWS account's expense. The setup wizard's role has only the two Bedrock invoke permissions, so the risk is model spend, not data access.

**Line 2 affects line 3.** `update-user-attrs` writes per-user connection values via Microsoft Graph extension attributes. `bootstrap` builds an endpoint for per-user MCP servers, skills and dynamic config. Required assignment covers those sign-ins too, along with Claude for Outlook's mailbox features.

**Lines 3 and 4 are reversed.** In the Microsoft Entra admin center, find `c2995f31-11e7-4882-b7a7-ef9def0a0266` under Enterprise applications, where it appears only after consent. Confirm admin consent under Permissions, including Microsoft Graph consent for Outlook, since self-consent ends once assignment is required. Add users under Users and groups, and change the setting under Properties last.

**Line 4 may miss people.** Group assignment requires Microsoft Entra ID P1 or P2 and excludes members of nested groups.